**The `/build-dashboard` skill: an introduction**

Anthropic's GitHub repository anthropics/knowledge-work-plugins contains a Data Analyst plugin, named `data`, and one of its skills is build-dashboard. It is invoked with a description and an optional data source:

```
/build-dashboard <description of dashboard> [data source]
```

The result is a self-contained interactive HTML dashboard with charts, filters, tables and professional styling. The file opens directly in a browser, and no server is required.

Four situations are named as fits for the skill. The first is an executive overview with KPI cards, which are small panels that show a headline number with its label. The second is turning query results into a self-contained report that can be shared. The third is a monitoring snapshot for a team, and the fourth is any case where several charts with filters need to sit in one file that a browser can open.

To get from a request to a finished file, the skill gives Claude seven steps in order: understand the dashboard requirements, gather the data, design the layout, build the HTML dashboard, implement chart types, add interactivity, and save and open the file.

Every chart is drawn with Chart.js, a JavaScript library that the page includes through a CDN (content delivery network). The data travels inside the HTML as JavaScript variables, so the dashboard makes no external data fetches. Readers can change a filter dropdown and have all charts and tables update simultaneously, sort table columns, and hover over charts for tooltips. Numbers are formatted with commas, as currency or as percentages.